**Listing telemetry destinations with AWS credentials**

An AWS access key ID, secret access key, session token, region and workspace ID are the inputs for the command below, which fetches an organization's telemetry destinations with a SigV4-signed request and no bearer token:

```bash
curl https://aws-external-anthropic.$AWS_REGION.api.aws/v1/organizations/telemetry_destinations \
    -H 'anthropic-version: 2026-10-21' \
    --aws-sigv4 "aws:amz:$AWS_REGION:aws-external-anthropic" \
    --user "$AWS_ACCESS_KEY_ID:$AWS_SECRET_ACCESS_KEY" \
    -H "x-amz-security-token: $AWS_SESSION_TOKEN" \
    -H "anthropic-workspace-id: $ANTHROPIC_AWS_WORKSPACE_ID"
```

The region appears twice, in the host and in the signing string, and the workspace ID goes in `anthropic-workspace-id`. This is the Claude Platform on AWS form of List Telemetry Destinations.